# Briefing: writing an example or a test for anthropic-sdk-python

Several rules in the CLAUDE.md of the Anthropic Python SDK repository depend on where a file lives. This briefing covers the ones that matter when moving between `examples/`, `tests/` and library code.

**Real backends.** Each example is a runnable script under `examples/` that talks to a real backend. The test suite behaves differently by default: a normal run calls no real endpoint, and the live tests that would are skipped until `ANTHROPIC_LIVE=1` is set.

**What an example must do.** Four expectations apply. It uses current model IDs, it reads its configuration from the environment, it stays on public API, and it contains no debug prints or workarounds.

**Printing.** Ruff, one of the linters the repository runs, has a short `select` list. Its `T201` rule bans `print` everywhere except `tests/`, `examples/`, `scripts/` and `bin/`. An example may therefore print without tripping the rule, although debug prints are still to be left out. Another selected rule, `TID251`, bans `functools.lru_cache`; the replacement is `lru_cache` from `_utils`. A `noqa` comment for a rule that isn't selected has no effect, so contributors don't add one.

**Importing the HTTP library.** Within the tests, `import httpx` resolves to `httpx2` by way of `tests/_alias_httpx.py`. That alias exists so `respx` can mock the client. An example or a library module imports the package under its own name:

```python
import httpx2
```

Outside the tests, the vendored files are the only ones that alias it.